Security policies and compliance requirements are Anthropic's examples of standards that must hold across every repository in an organization using Claude Code. Such standards can be placed in a file that reaches developer machines through MDM or config management and that no individual's settings can exclude. That file is a centrally managed CLAUDE.md.